**`[Pasted text #N]` and recalled prompts in Claude Code**

`[Pasted text #N]` is the string that stands for pasted content in a Claude Code prompt. When you recall a prompt that included pasted text from command history and resubmit it, Claude Code sends the full pasted content again. There is one exception to the resend: the content may have been cleaned up since then. In that case Claude Code does not send the literal `[Pasted text #N]` string.